Not every Claude request that a platform sends for a customer produces a readable copy in the customer's bucket. The condition is that the request leads to a Safety Case, a record reviewed by the customer's team. Only then does a customer-held bucket in Enterprise Frontier Safeguards (EFS) get the readable prompt and response copy, which is called a Transcript.